Finance asks Omar to bill each team for the machines that their Claude Code sessions start, and to trace every machine back to the request that created its session. He was about to log user emails for this.

The `spawn-runner` hook in Claude Code self-hosted environments (public beta on Team and Enterprise plans) provisions one runner per spawn request and receives better identifiers. `CLAUDE_RUNNER_ACCOUNT_ID` is the tagged ID of the account that enqueued the session, meant for per-account routing, quota or chargeback but not as a dedup key. `CLAUDE_RUNNER_CORRELATION_ID` echoes the ID supplied at session create, which maps the work order to the creating request; it is empty when the session has none. `CLAUDE_RUNNER_POOL_ID` names the environment to join, in `ccpool_...` form.

`CLAUDE_RUNNER_ACCOUNT_EMAIL` is personally identifiable information and should not be logged. It and the account ID are empty when unavailable.